**Continue requests on a message thread leave out `system` and `tools`, so I left out `fallbacks` as well. Now I get a 400. What did I miss?**

`fallbacks` follows a different rule. In message threads (beta on the Claude API), a continue request omits `system` and `tools` because the thread keeps the values from the create request. The `fallbacks` parameter for server-side fallback has to be resent: if the thread was created with it, a continue request that drops it returns a 400 error with the code `thread_fingerprint_mismatch`. The opposite mistake, adding `fallbacks` to a thread created without them, returns the same error. Put `fallbacks` back on your continue requests. Its value may differ from the earlier one.